An engineer at a sports-league scheduling app drafts a message to Anthropic the moment a stadium operator's record fails to show the expected go-ahead. A colleague suggests holding it.

Escalation is the last of four checks when an end customer's zero data retention (ZDR) status, `data_retention_exemption.status` on their Claude API user profile, isn't `active`. First the app asks the operator whether its application is in review, declined, or still approved. Next it asks whether the profile was linked to the organization Anthropic approved. Third, it confirms its own prerequisites, that it accepted the Platform Zero Data Retention terms, and that `access_type` is `application`.

If the operator is approved and the status still isn't `active` after all that, the engineer asks the account team to have Anthropic check the user profile. The operator's requests stay in the workspace with 30-day retention in the meantime.